**Q: I'm new to this and nervous about overwriting things. How can I find out what Claude Tag settings our Slack workspace already has before I run my first `terraform apply`?**

Import the workspace into Terraform and run a plan. That is how the Anthropic Terraform provider's documentation says to see what is stored before applying `anthropic_beta_claude_tag_slack_workspace`. For each stored setting you want to keep, add it to the resource's `settings` argument.

The import step matters because a workspace can already hold settings, for example from claude.ai. Without it, the first apply clears any stored `enabled`, `instructions`, `model`, `environment_id` and `guest_policy` that `settings` leaves out, and the plan does not list them. Cleared settings are inherited, and their old values cannot be restored.